**Checking when an MCP OAuth vault credential's token expires**

The expiry time of the access token on an MCP OAuth credential in an Anthropic vault is reported in RFC 3339 as `expires_at`; when the expiry isn't known, the value is absent. If the credential supports token refresh, its refresh token configuration appears as `refresh`. The MCP server it authenticates against has its URL in the Sensitive field `mcp_server_url`. The Anthropic Terraform provider, in public beta, groups these three under `auth.mcp_oauth` in the `anthropic_beta_vault_credential` data source.

```
auth.mcp_oauth.expires_at
auth.mcp_oauth.refresh
auth.mcp_oauth.mcp_server_url
```